An engineer at a market research firm builds an agent that must gather data, analyze it and write a report. The three tasks call for different instructions and different tools, and he would like to pick a model for each one separately. Multiagent orchestration in Claude Managed Agents fits this shape of work. Anthropic announced it in public beta on May 6, 2026, under the `managed-agents-2026-04-01` beta header.

In this arrangement a lead agent breaks the job into pieces and hands each piece to a specialist, which is an agent with its own model, prompt, and tools. For the report, one specialist could carry a prompt and tools for gathering data, a second could be set up for analysis, and a third for writing. Dividing the job and handing out the pieces is the lead agent's role.